**Why link sharing may be grayed out on a Team or Enterprise artifact**

When a Claude Team or Enterprise user can't select "Anyone with the link," the person to ask is an Owner or Primary Owner. That option needs either External sharing switched on or an Owner's individual approval for the artifact. In organizations with a HIPAA-ready configuration, not even Owners and Primary Owners can enable it. The other choices in the menu are "Anyone at [your organization's name]" and "Only people invited," and the label stays at "Only you" while nobody has been added.